New to medical software sales, Dana has connected her CRM to Claude but isn't sure what to type beyond "help me with my deal." A good deal preparation prompt has two parts: a description of the current deal, and a statement of what she wants to learn from similar ones.

For the first part, she names the industry, company size, deal value, product of interest and the buyer's concerns: "I'm working on a healthcare deal, mid-market, around 180 employees, about $60K. They're interested in our patient engagement platform but worried about integration and how long implementation takes."

For the second, she asks Claude to pull similar healthcare deals closed in the last year or two and show how long they take, what price they usually close at, which issues typically come up, and which reps have handled such deals, so she can talk to them.